A computing teacher is planning a workshop in which students add notifications to their own apps, and she wants a checklist to send out beforehand so that nobody stalls in the first ten minutes. For the OneSignal plugin for Claude Code, four things are needed. Each student must have a OneSignal account, and a free one is enough. They need their App ID. They need a REST API key, set as an environment variable. Their machines must also have Python 3.7 or newer. She may want to add one note to the checklist: the first time Claude uses the plugin's bundled OneSignal MCP server, each student will sign in once through a browser. With those in place, students install the plugin and describe what they want.